To keep Claude Fable 5.1 from ending its turn with work undone, a system prompt should say two things: that already requested work and announced next steps are to be carried out without asking, and that the user's request defines what must be delivered. Anthropic supplies text for each. The first message is the autonomy block ("You are operating autonomously. …") and the second is the block headed "Delivering work." They mitigate the problem together, so both belong in the prompt. If space allows only one, choose the first, since most of the benefit survives.